**An MCP tool definition returned by `tools/list`**

A tool definition is what the Model Context Protocol (MCP) method `tools/list` returns for each available tool. The example `searchFlights` definition has five fields: `name`, `title`, `description`, `inputSchema` and `outputSchema`. Both schemas use JSON Schema.

```json
{
  "name": "searchFlights",
  "title": "Search Flights",
  "description": "Search for available flights",
  "inputSchema": {
    "type": "object",
    "properties": {
      "origin": { "type": "string", "description": "Departure city" },
      "destination": { "type": "string", "description": "Arrival city" },
      "date": {
        "type": "string",
        "format": "date",
        "description": "Travel date"
      }
    },
    "required": ["origin", "destination", "date"]
  },
  "outputSchema": {
    "type": "object",
    "properties": {
      "flights": {
        "type": "array",
        "items": {
          "type": "object",
          "properties": {
            "flightNumber": { "type": "string" },
            "priceUsd": { "type": "number" }
          },
          "required": ["flightNumber", "priceUsd"]
        }
      }
    },
    "required": ["flights"]
  }
}
```